The profile route in the Claude for Manufacturing plugin stores a plant's commercial rates for users who cannot set environment variables, and the plugin states what this gives up. The rates are plain text in the plant's Claude memory, and anyone at the plant with access to that memory can read them. The `onboarding` skill says so before it asks for the numbers.